The `max_tokens` value of an on-demand compaction call (Claude API beta, header `compact-2026-09-04`) is shared between the summary and any thinking Claude does before writing it. Reaching the limit means no summary is returned. Java and PHP spell the parameter `maxTokens`; C# and Go use `MaxTokens`. Anthropic's examples allow 16,000 tokens, as in this Python call:

```python
response = client.beta.messages.create(
    model="claude-opus-5-6",
    max_tokens=16000,
    betas=["compact-2026-09-04"],
    messages=history,
    compaction={"type": "summarize"},
)
```